A houseplant-care chat app moves to Claude Haiku 5.5. It compacts older turns, keeps recent ones, and wants mismatched reasoning dropped instead of blocking replies. Its thinking setting is not the adaptive one.

That matters. On Claude Sonnet 5.5 and Claude Haiku 5.5, `block_binding`, which controls what happens when a resent thinking block fails the check against its conversation, works only with adaptive thinking:

```python
thinking={"type": "adaptive",
          "block_binding": {"prefix_mismatch_behavior": "drop_block"}}
```

This needs the `thinking-binding-controls-2026-08-01` beta header beside `compact-2026-09-04`.

An app that stays on another thinking setting with these two models has two choices. It can make sure every condition for kept thinking holds: each compaction runs on a model with preserved thinking, kept turns directly follow the summarized messages unchanged, and `system` and `tools` stay the same. Or it can remove the `thinking` and `redacted_thinking` blocks from the kept turns.